Two engineers at sister companies compare notes on scanning their code for vulnerabilities. Dana's scan, run with Anthropic API access, kept going. Felix, whose company uses Microsoft Foundry, saw a request end with a refusal message, and he suspects a broken installation.

The difference can come from the provider. During a scan with the Claude Security plugin for Claude Code, a model's safeguards may flag a request. Automatic model fallback is the Claude Code feature that re-runs such a flagged request. On Amazon Bedrock, Google Cloud's Agent Platform, and Microsoft Foundry, the request can end with a refusal message instead, depending on how the deployment is set up.

Felix should therefore look at how his Foundry deployment is set up. If the session says that safeguards stopped one of the scan's agents, he can't continue that scan and starts a new one.